Run a list command of Claude Platform's `ant` CLI in a terminal, and by default an interactive explorer opens. That default can get in the way when you only want results printed, for example the text of the messages in a Claude Managed Agents session. The explorer can be overridden with one flag, which is `--format auto`:

```bash
ant beta:sessions:events list --session-id <session_id> \
  --type agent.message --transform 'content.0.text' --raw-output --format auto
```